Anthropic's financial services guide to building autonomous AI agents sets out three things that agents in this industry must do. They need to understand complex regulations, handle sensitive data securely and explain every decision they make. The guide's reason is that a single wrong calculation or data breach can trigger serious consequences. These requirements open chapter 03, "Better together: How Anthropic and AWS power autonomous AI agents", which says that building such agents requires exceptional precision and accountability.